If a Claude Managed Agents session (beta) authenticates to an MCP server with a different token than you expected, check whether several of its vaults hold a credential for that server. The first vault containing a match wins, and matches in later vaults go unused. To make a particular vault's credential prevail, put that vault ahead of the others in the `vault_ids` list when you create the session.